**I return `systemMessage` from a hook in the Claude Agent SDK to give the model some extra instructions. From the name, I figured it works like a system prompt. Why doesn't it reach the model?**

Despite the name, `systemMessage` is addressed to the user. The field shows a message to the person using your app and is not directed at the model.

The output for your purpose is `additionalContext`. Return it from the hook when you want to pass context to the model. As a rule for choosing between them: text a person should read goes in `systemMessage`, and information for the model goes in `additionalContext`.